"Where is the separate safety report for Mythos?" asks the maintainer of an internal wiki at a penetration-testing firm. Her model table has one row for Claude Fable 5.1 and another for Claude Mythos 5.1, and she has left the second row's link cell empty while she hunts for another document.

Both cells take the same link. Anthropic publishes a single system card, the document that records safety evaluations and deployment decisions, for Claude Fable 5.1 and Claude Mythos 5.1 together: https://www.anthropic.com/claude-fable-5-1-mythos-5-1-system-card.

The two models are closely related. Claude Mythos 5.1 has the same capabilities, specifications and pricing as Claude Fable 5.1, but it is offered only to organizations verified through Anthropic's verification programs, such as the Cyber Verification Program. A firm that wants access applies to the program covering its use case, or contacts its Anthropic, AWS, or Google Cloud account team.